**Why are the thinking blocks empty, and what's hidden in them?**

*First week with Claude Opus 5.6 and tools. I get `thinking` blocks with no text. I also see short remarks between tool calls but never longer ones. Is something wrong?*

This is the default behavior of Claude Opus 5.6 (`claude-opus-5-6`) on the Messages API. Its `thinking` blocks arrive empty, and that conceals two things. The first is the model's reasoning. The second is its progress updates, meaning any text between tool calls that runs longer than a sentence or two.

Text between tool calls that is shorter than that remains in `text` blocks, which explains the brief remarks you see. To get summaries of the hidden content, set the `display` field of `thinking` to `"summarized"`, or to `"updates"` (beta) for progress updates alone.